Suppose one business unit signs in through Okta, another through Microsoft Entra ID, and the two identity providers cannot be joined into a shared sign-in. In Claude Enterprise, that company needs more than one organization, the boundary that encloses members, groups, settings, and data. It sets up an organization for each identity boundary and configures each separately, a pattern described as splitting along identity lines.